Common editing actions in a Claude Slides deck have shortcuts on Windows and Mac. On Windows, copying an object, or a whole slide when the thumbnail list has focus, is Ctrl+D. Bold, italic, and underline on a text box are Ctrl+B, Ctrl+I, and Ctrl+U. Undo is Ctrl+Z, and redo is Ctrl+Shift+Z or Ctrl+Y. Zooming in, zooming out, and fitting to the window are Ctrl+Plus, Ctrl+Minus, and Ctrl+0. Mac users press Cmd in place of Ctrl, with Cmd+Shift+Z as the redo shortcut.